**Two reasons a plugin bundle is missing from the Claude directory**

A submission can be marked as published and still have no listing, because the directory team at Anthropic has yet to list it. The next step there is Anthropic's, and the developer portal shows **Not live yet**. In the other case the plugin can't be seen in the directory, and a developer who wants it to return makes the request with **Relist plugin**. That status is **Delisted**.